**Q: Our request channel is busy and people forget to tag Claude. I thought it only ever responded to @-mentions. Is there a way around that?**

Claude Tag isn't limited to mentions. It already picks up untagged Slack posts when it judges a reply is warranted, and it weighs rules saved in channel memory in that judgment. You can add one:

```text
@Claude remember for this channel: treat every top-level post as a task and pick it up without waiting for a mention.
```

Teammates then don't have to remember to tag Claude on posts with a concrete ask. The rule is not a guarantee: Claude may still not respond if a post doesn't specify a need, or if a teammate has already claimed the task.